When one assumption changes, the whole financial model behind an initiation report should update. That test, worded as "change assumption → entire model updates", sits beside four others: a discounted cash flow (DCF) valuation tied to the assumptions and projections, an absence of errors and circular references, names on every important cell and range, and dynamic sensitivity tables. The five checks form the model functionality part of the quality checklist in the initiating-coverage skill, found in the equity-research plugin of Anthropic's anthropics/financial-services repository.